Cowork in the cloud means that Claude's work in a Claude Cowork session runs on Anthropic's servers instead of the user's computer. Sessions and files are saved to the user's Claude account. As a result, work continues in the background after the laptop is closed, and the same sessions and files are available on desktop, web, and mobile.